When no organization at all is allowed to log in to Claude Code on a machine with managed settings (the policy deployed by an administrator), one cause is an invalid value for `forceLoginOrgUUID`. The block on logins continues until the administrator corrects that value. An empty list is the fallback for a second key: Claude Code reads a present but invalid `allowedAdminConsoleOrgUUIDs` as a list containing nothing, and it keeps doing so until the setting is repaired.